**Sample request to a Console Admin: please move our sign-in app to RS256**

A developer without the Admin role cannot change how Anthropic signs an app's Sign in with Claude (beta) ID tokens. A message like this one gives the Admin what they need.

> **Why we're asking.** Our login service rejected the ID token. The header's `alg` field, which names the signing algorithm, read ES256, while the service expects RS256. The remedies go in order: set the service to ES256, switch the app to RS256, or verify the signature ourselves. This service can't verify ES256, so the second remedy is the first that fits.
>
> **What to do.** It requires the Admin role in our Claude Console organization. Open the app from https://platform.claude.com/customers/oauth-apps, go to the **Settings** tab, set **ID token signing algorithm** to **RS256**, and click **Save changes**.
>
> **What to expect.** The change lands within 2 minutes. During that time a token may be signed with ES256 or RS256. Our login service accepts only RS256, so it might turn away a sign-in in that window.
>
> **Our hand-written verifier.** A second service checks signatures itself and normally rejects any `alg` other than the one on the **Settings** tab. We will have it accept both ES256 and RS256 while the switch is under way, then RS256 alone.
>
> **What stays the same.** Sign-ins and refreshes both move to the new algorithm, but `sub` is unchanged and refresh tokens are not revoked.
>
> **How to undo it.** Set **ID token signing algorithm** back to **ES256**.